**Q: I turned to tool-result clearing because I heard it shrinks context, but my Claude API agent is mostly long back-and-forth conversation with hardly any tools. Did I pick wrong?**

Probably. Tool-result clearing removes old, re-fetchable tool output, and your context is mostly dialogue. When dialogue is the primary context, compaction is the primitive worth trying first. Compaction distills the context window into a summary that replaces an entire run of turns, so the agent can keep going when the conversation gets long.

Compaction is lossy, and the thing to watch is specific figures getting summarized away. If a user stated an exact quantity early on, check that it survives. The summarizer prompt, default or custom, determines what is kept, so test it on your own conversations.